**We want to build a product on a model at the Red Team Access tier. Is passing the pen test enough to launch?**

No. Under the Anthropic Cyber Defender Program Requirements, which apply to organizations approved to offer managed services or constrained products through the Cyber Verification Program, a Constrained Offering at the Red Team Access tier also needs a formal review for productizing with Red Team Access capability. On top of that review, you must meet any added requirements that Anthropic sends you in writing. A product at this tier counts as an Offensive Constrained Offering, meaning one above the Defense Access tier. For those offerings, the extra requirements depend on the product, and Anthropic provides them in writing before it issues your Offering Approval. You have to meet them and keep meeting them.